`claude_code_self_hosted_runner_sessions_started_total{client_platform}` counts the session child processes that a Claude Code self-hosted runner has spawned over its lifetime. The runner executes cloud sessions on your hosts (public beta on Team and Enterprise plans). Prometheus gets one series per session origin, such as `web_claude_ai`, `ios`, `android`, `desktop_app` or `claude_code_cli`, with `unknown` used when the server didn't send one. Use `sum()` for the fleet total:

```
sum(claude_code_self_hosted_runner_sessions_started_total)
```